**Q: Whenever I ask an AI about my research, I get bland advice that could apply to any lab. Is that just the limit of these tools?**

Missing context is a common cause. AIs tend to produce generic answers unless they have context about your work.

The Claude Academy course AI Fluency for Scientists (beta) addresses this in the section Give AI the context and goals it needs. It shows what an AI needs to know in order to be helpful, and how to make that context persist from one session to the next. When you finish the section, Claude already knows your research, your methods and your goals, and you have five experiments to try with it.